The Claude Code self-hosted Agent Proxy (public beta) reaches the Anthropic API on port 443, and its requests must keep their headers and query parameters along the way. Make sure that no device between the proxy and the Anthropic API removes either one. The rule applies on the direct route and also when traffic passes through a corporate egress proxy.